A university lab manager approved the lab's group chat for the bot that relays messages to Claude Code. Then a visiting student joined the group, typed a request, and it landed in the session.

The bot is a Claude Code channel, an MCP server that pushes events into a session; channels are in research preview, and Team and Enterprise organizations must explicitly enable them. Its allowlist check was looking at the wrong identity. It tested the chat or room, `message.chat.id`, when it should test the sender, `message.from.id`. In group chats those values differ, so gating on the room lets anyone in an allowlisted group inject messages into the session.

The corrected TypeScript check, placed before the event is emitted:

```ts
if (!allowed.has(message.from.id)) {  // sender, not room
  return  // drop silently
}
await mcp.notification({ ... })
```

Here `allowed` is the set of approved senders, so it must now hold people's IDs instead of the group's.